**Cowork gives me two ways to retry after our security server says no: edit, or Restart from here. What does each one send?**

**Restart from here** resends the whole message unchanged, so the content that was denied goes right back for another verdict. Editing lets you change the text, but it's an option only when the denied message is your latest one, and the edit resends any attached files.

That matters because the denial comes from Inference hooks, the Claude Enterprise feature that has your organization's AI security server allow or deny each governed request before inference. To continue, the denied content has to be absent from what Cowork sends next. When it's in a file or an earlier message, select **New task** instead.